The only lawyer at a small company needs a board consent for a financing round signed today, and no external firm has been engaged. Claude has halted and asked for an outside look, so she needs to find someone fast.

The stop message in the written-consent skill of the corporate-legal plugin (anthropics/claude-for-legal) covers her position. It says that her professional regulator can point her to a lawyer referral service that can find a lawyer same-day if needed. The message names the state bar in the US, the SRA or Bar Standards Board in England & Wales, and the Law Society in Scotland, NI, Ireland, Canada or Australia. Elsewhere, it refers to the jurisdiction's equivalent.

She can meanwhile choose the path in which Claude drafts, outside counsel reviews, and signatures come afterward.